Before relying on a reference, a tech lead at a tutoring company wants to know which Zoom documentation it was checked against. Her team's iPad app has to sign tutors in, let students enter calls, and make sense of failures.

The Meeting SDK iOS Guide in the Zoom plugin for Claude answers this in its validation snapshot. Its documentation coverage includes the setup/get-started pages, the feature tracks for the default UI and the custom UI, PKCE/start/join/auth, and the FAQ/error-code pages. Separately, its API reference snapshot includes class/protocol maps, file references and member lists.

She can map her needs onto that list. Sign-in and entering calls fall under PKCE/start/join/auth, failures fall under the FAQ and error-code pages, and questions about which class or protocol holds a given member fall under the API reference snapshot.